**A directory and a token for each codebase**

With two repositories in one sandbox, each gets its own directory and its own credential field. Claude Managed Agents (beta) takes both settings per entry, through `mount_path` and `authorization_token` on each `github_repository` resource. The Python below places `org/backend` in `/workspace/backend` and `org/frontend` in `/workspace/frontend`:

```python
resources = [
    {"type": "github_repository",
     "url": "https://github.com/org/backend",
     "mount_path": "/workspace/backend",
     "authorization_token": "ghp_your_github_token"},
    {"type": "github_repository",
     "url": "https://github.com/org/frontend",
     "mount_path": "/workspace/frontend",
     "authorization_token": "ghp_your_github_token"},
]
```

Fine-grained personal access tokens with minimum required permissions are recommended over tokens with broad account access.